**Welcome note for the engineer taking over transparency log checks**

You now own the job that verifies our Access Transparency log on Claude Platform. That log, which is in beta and read through the Compliance API, is a signed, append-only record of Access Transparency events. A checkpoint is the signed statement that commits to every entry so far. Our verifier is `axt-verify`, Anthropic's open-source Go binary.

To rebuild the job on a fresh host, you need Go 1.27 or newer and these lines:

```bash
go install github.com/anthropics/axt-verify/cmd/axt-verify@latest

export ANTHROPIC_COMPLIANCE_ACCESS_KEY="<your Compliance Access Key>"
axt-verify --org <org UUID> \
  --state /var/lib/axt-verify/<org UUID>.state \
  run
```

Don't go looking for a key flag or a credentials file. The tool reads the Compliance Access Key from that environment variable and from nowhere else.

Of the three checking commands, `run` is the complete one and belongs in the scheduler. Daily is the minimum, and hourly is reasonable. `checkpoint` stops after the checkpoint and append-only steps. `events FILE` verifies events we already hold, without reading the Activity Feed and without touching the state file.

The `--state` file is the job's memory. A run proves that today's log extends the checkpoint that the last run saved, and it compares any event it verified before against what it recorded at the time. When it finishes, it writes the new checkpoint and its progress back to the file, and the next run begins there.

We authenticate with a parent-organization key, which explains the several scheduler entries you will find. Each child organization gets its own copy of `axt-verify`, with a distinct `--org` value and a distinct `--state` file.